To give Claude a real browser, the Claude plugin marketplace lists a plugin made for that purpose. With it, the browser that Claude gets can be the Chrome belonging to the user, or it can be a Browser Use Cloud browser instead. The plugin's name is Browser Use, and its marketplace page sits at the address claude.com/marketplace/plugins/browser-use.